**In my terminal I interrupt Claude Code when it goes off track, then fix a file or reprompt. What do I do when Claude is mid-task in Slack?**

Reply in the Slack thread. With Claude Tag, the thread is the session, and a reply there takes the place of interrupting Claude Code to edit a file or write a new prompt. Your correction or added constraint arrives as a message, and Claude folds it into the task already running. For example, if you notice the work should leave the tests directory alone, say so in the thread. Keep the reply in the same thread, because each thread is its own session with its own sandbox.